Graded work on Claude Managed Agents (beta) is requested by sending an event, and session creation has no outcome field to fill in. In the Python SDK, `client.beta.sessions.create(agent=AGENT_ID, environment_id=ENVIRONMENT_ID, ...)` returns a normal session. Its `session.id` is then passed to `client.beta.sessions.events.send(session_id=session.id, events=[...])`, where the list holds the task description and rubric in an event of type `"user.define_outcome"`.